Questions about spend anomalies, data-source health, geo experiments and saturation line up with four tool names available to Claude: `detect_spend_anomalies`, `get_data_source_health`, `get_geo_experiments` and `get_channel_saturation_curves`. Attribution, channel comparison and creative have `get_attribution_report`, `compare_channel_measurements` and `get_creative_performance`, while Marketing Mix Modeling (MMM) has `list_mmm_models` and `get_mmm_report`. These measurement and reporting tools all come with the Lifesight connector, which links Claude to a Lifesight workspace.